A purity of 96.4%, set against the lab's own 96.33%, was the outcome of a chemistry example that Anthropic described on December 15, 2026. The raw data files came from a routine quality-control sample, and processing and interpreting them took less than 25 minutes. Anthropic said the results matched the lab's processing. The tool that did the analysis was Claude Science.